After editing a system prompt or changing which tools an agent has, a developer will want to see how the agent behaves. In the Claude Console, this takes no navigation away from the page: a test session is started, messages are sent, and the event stream is visible as it arrives. The feature is the inline session runner for Claude Managed Agents, which is in beta, and it is the fastest way to confirm that a prompt and tool selection work as intended.